**My manager wants proof that Claude can reach our internal MCP server through the tunnel. How do I demonstrate that?**

Make a call from Anthropic's side. For a Docker Compose deployment of MCP tunnels on Claude Platform (research preview), end-to-end verification means calling one of the upstream MCP servers, which are the servers listed under `routes` in the proxy config, through the tunnel. You can attach an upstream server to a Managed Agent or to the Messages API.

If you deployed the sample MCP server behind the `echo` route, its routed URL is:

```
https://echo.<your-tunnel-domain>/mcp
```

Substitute your own tunnel domain, which has the form `abcd1234.tunnel.anthropic.com`. Should the call fail, the MCP tunnels troubleshooting guide covers connectivity, TLS and routing issues.